**Q: Our bucket lives in Google Cloud. Which details about it can I read when I list External Storage with Anthropic's Terraform provider?**

Look at the `provider_config.gcp` block on each item that the `anthropic_beta_external_storages` data source returns. It has three read-only attributes, all strings. `bucket_name` is the bucket's name, given without `gs://`. `project_number` is the number of the Google Cloud project that holds the bucket. `region` is the bucket's Google Cloud region.

The project is identified by its number, and that number is typed as a String. The sibling block, `provider_config.aws`, describes AWS buckets and has `account_id` where the `gcp` block has `project_number`.